Yuki lets the command `ant beta:worker poll --on-work` watch for managed-agents work and hand each item to her Go program. She has started writing code that collects the work ID, environment ID, session ID and environment key and copies each into a struct.

The Anthropic Go SDK's self-hosted environment worker saves her that step. `worker.HandleItem` processes one already-claimed work item, and empty fields in its `environments.HandleItemOptions` fall back to four environment variables: `ANTHROPIC_WORK_ID`, `ANTHROPIC_ENVIRONMENT_ID`, `ANTHROPIC_SESSION_ID` and `ANTHROPIC_ENVIRONMENT_KEY`. The `ant beta:worker poll --on-work` command sets those variables, so her program can leave the fields empty:

```go
worker.HandleItem(ctx, environments.HandleItemOptions{})
```

The `worker` comes from `environments.NewEnvironmentWorker`, in `github.com/anthropics/anthropic-sdk-go/v2/lib/environments`. The fallback applies to fields that are left empty.